**Finishing a long Claude response without SDK automation**

A developer who wants Claude to continue a long, cut-off response, and who isn't relying on an SDK to resume automatically, can drive the process from application code. Two things are needed: an opening request with the feature turned on, and then one follow-up request for every pause, each carrying the resumption token that the latest paused response supplied. The follow-ups stop when the turn is over. This is the manual way to resume a turn with Resumable Messages, a Claude API feature in beta.